How often does a feature work the first time someone asks an AI for it? A bakery owner who wants to add an order form to a homemade web app has this question, because she has only short gaps in her day and cannot spend them rephrasing one request many times.

Anthropic's case study of Lazy AI gives a number for that platform. Lazy AI lets users build web applications through conversational prompts, and it integrated Claude 3.5 Sonnet for coding tasks. After the integration, the case study reports, the platform reached a 73% success rate for first-attempt feature implementation. The measure counts features implemented successfully on the first try. The case study links this rate to faster realization of ideas with fewer iterations, meaning fewer repeated attempts, which is the cost the bakery owner cares about.